Within its AI/ML data rights procedure, the saas-msa-review skill (commercial-legal plugin, Anthropic's claude-for-legal repository) tests a vendor's claim to train only on "anonymized" or "aggregated" data. It says "anonymized" without a definition is weak and has Claude ask whether it meets GDPR Recital 26, HIPAA Safe Harbor or another named standard, and whether it is reversible. The next step, competitive contamination, asks whether a vendor serving the customer's competitors offers a competitive isolation commitment, since training could leak competitive intelligence into outputs those competitors see.